**How do I know an Azure subscription is actually linked to Anthropic? I clicked "I've granted access" and figured that was the end.**

That button only marks the end of the access setup in your cloud, and the Verification Portal still has to check it. To finish, click **Verify**. Once the portal reports that the account is linked, work through any further prompts it shows and click **Done**. That takes you to the account's page, where a successful link has the status **Linked**. The same final step applies to AWS accounts and Google Cloud projects. If you see another status or an error, look it up on the Linked cloud accounts troubleshooting page. Until you finish, the portal keeps your attempt only in the browser where you clicked **I've granted access**.